**What do you actually get with Social Ads by OG?**

The Social Ads by OG plugin in the Claude marketplace includes six components, one for each ad platform it supports. They are named `linkedin-ads`, `meta-ads`, `pinterest-ads`, `reddit-ads`, `snapchat-ads` and `tiktok-ads`. The listing describes each one as working "with Opus Growth", as in "LinkedIn Ads with Opus Growth" or "TikTok Ads with Opus Growth". Facebook and Instagram don't have separate components, since both fall under `meta-ads`, which is described as "Meta Ads (Facebook and Instagram) with Opus Growth".